Multiplying a Claude API call's total tokens by a single price gives the wrong cost, because four kinds of token are billed differently. For example, 1,000 tokens written to the prompt cache are billed like 1,250 regular input tokens with the 5-minute duration, or like 2,000 with the 1-hour duration. Tokens read from the cache cost a model-dependent fraction of base input, while output and regular input have their own rates. All four counts come from the logged `usage` object, and the current rates and multipliers should come from the pricing page rather than from memory.